**Two quick Claude Code questions: can I remove a plugin marketplace at just one scope, and can our OpenTelemetry metrics show how a session was launched?**

Claude Code 2.1.152 covered both. It let `claude plugin marketplace remove` accept `--scope user|project|local`, bringing it in line with `marketplace add`, `install` and `uninstall`.

For telemetry, the release added the session entrypoint as an OpenTelemetry metric attribute named `app.entrypoint`. The attribute is opt-in, and you turn it on by setting this environment variable:

```
OTEL_METRICS_INCLUDE_ENTRYPOINT=true
```